Marta runs operations at a design studio where the staff share a Claude organization. Someone renamed a project last week, and she has been asking around in chat to find out who did it. She wonders whether Claude keeps a record of such actions that she could simply read.

Claude has audit logs for this. They are a record of events in an organization, such as sign-ins, invites and project renames, and each entry shows when it was written and, if available, who acted. Audit logs are available for Enterprise organizations only, so Marta's first step is to check her studio's plan. If it isn't an Enterprise organization, the feature isn't available to her. If it is, she can look for the `project_renamed` event in the logs.